**A new tool is missing for a test account**

Up to about six hours can pass before a newly added tool shows up for an account that had already connected to your Claude connector. Order is what avoids the wait: when you test an experimental file transfer tool that only test accounts can see, register each account as a tester on your MCP server first, and connect it afterward. The delay arises because Claude can keep each account's earlier `tools/list` response for that period.